Volunteers coordinating a food bank's warehouses join Claude Enterprise by invitation, and afterwards someone sorts each one into a site team by hand. The nonprofit's developer wants the sign-up form to put the team on the invitation itself.

Admin API user management can assign groups on an invite, provided that the Enterprise Admin API key holds a specific pair of scopes: `write:members` and `write:rbac_groups`. The first creates and withdraws invites, and the second adds and removes group members. A key with only one of them can't assign groups on an invite. The same pair is what assigns the `managed` role on an invite or a role change.

Only the primary owner can select these scopes. If the form also displays the existing groups to pick from, the key needs `read:rbac_groups`, because write scopes don't cover those read endpoints.